**I have a plugin with its own ship command, and now Claude Code says `Nothing started. /ship is a command built into Claude Code`. How do I choose which one runs?**

That message means two commands share a name: Claude Code's built-in `/ship`, which opens pull requests, and another one, such as your plugin's. To run the plugin's version, type its full name, which you can copy from the message or find in the `/` menu. It looks like this:

```text
/my-plugin:ship
```

If you wanted the built-in command, type `/ship` again. A name clash on `/steward` produces the equivalent message and works the same way: the full name for the other command, `/steward` again for the built-in one.